**Q: I'm sorting Anthropic's customer stories by category. Am I right that the Amazon Q in Connect one goes under software, with AWS as the partner?**

Yes, that matches how Anthropic labels it. The case study, titled "Amazon Q in Connect transforms customer service for agents and customers with Claude," lists the industry as Software and the partner as AWS. Its other profile fields give the company size as Large, the location as North America and the product as Claude Platform. The subject of the story is Amazon Q in Connect, the AI-driven customer service assistant that Amazon Connect powers with Claude to support both customer service agents and end-customers.